**Design note: personal and shared memory for a retail agent**

*Context.* Our shopping assistant runs on Claude Managed Agents and needs two kinds of knowledge: what one customer likes, and what the brand wants every customer's session to know. Both fit memory stores, which are persistent file collections mounted under `/mnt/memory/` in the agent's environment. The feature is in public beta, and its API may change before general availability.

*Decision.* We follow a common layout. Every customer gets a read-write store of their own. A single read-only store holds brand-wide material (current promotions, sizing guidance, stock notes) and is shared by all sessions. This uses two of the eight stores that a session may attach, and each attachment has its own access level.

*Implementation in the Anthropic Python SDK.* The shared store is created from a name and a description. Each store then gets one `memory_store` entry in `resources`. Here `agent`, `environment` and the customer's `store` already exist.

```python
catalog = client.beta.memory_stores.create(
    name="Product Catalog Notes",
    description="Current promotions, sizing guidance, and stock notes.",
)

session = client.beta.sessions.create(
    agent={"type": "agent", "id": agent.id, "version": agent.version},
    environment_id=environment.id,
    resources=[
        {
            "type": "memory_store",
            "memory_store_id": store.id,
            "access": "read_write",
            "instructions": "This customer's personal preferences.",
        },
        {
            "type": "memory_store",
            "memory_store_id": catalog.id,
            "access": "read_only",
            "instructions": "Brand-wide product guidance. Consult before recommending items.",
        },
    ],
)
```

*Labeling the stores.* With two directories mounted, the agent should be told what each one is for. Every entry can carry a separate `instructions` string for that purpose, so the catalog entry asks to be consulted before recommendations while the customer entry identifies its content as personal preferences.